**Rewriting a budgeted thinking call for Claude Opus 5.6**

*Python SDK, coming from Claude Opus 4.6. I built a lookup table that maps each of our `budget_tokens` values to an effort level. Is that the right approach?*

Set the table aside. Claude Opus 5.6 returns a 400 error for thinking budgets, and the recommended path is to measure effort levels on your own tasks instead of converting a `budget_tokens` number. Change the thinking type to `"adaptive"` and add an effort level, which governs how much the model thinks:

```python
client.messages.create(
    model="claude-opus-5-6",
    max_tokens=16000,
    thinking={"type": "adaptive"},
    output_config={"effort": "medium"},
    messages=[{"role": "user", "content": "..."}],
)
```

`medium` is the place to begin. The other accepted values are `"max"`, `"xhigh"`, `"high"` and `"low"`. Run several of them against the work your application really does and choose from those results.